**Risk register: an Amazon S3 bucket as EFS customer-owned storage**

Enterprise Frontier Safeguards (EFS) is in beta. With customer-owned storage, a workspace's Sealed Safety Data sits in a bucket in your own cloud account. The four entries below cover cases where an action on an Amazon S3 setup doesn't do what it appears to do. `ReviewExpiryDays` (`review_expiry_days` in Terraform) is the number of days after which Safety Case files and your team's responses expire.

**R1. A deleted file is still there.** A Safety Case file or response that is deleted, replaced, or expired remains as an earlier version for the same number of days again. Summaries are the exception and remain for at most 3 days. *Control:* to remove a file at once, delete all its versions.

**R2. A lower number removes existing data.** The setting isn't confined to future files. Reducing it can expire older files and remove earlier versions that are already in the bucket. *Control:* check what the bucket holds before lowering the value.

**R3. A Terraform apply resets the value.** Running an apply without `review_expiry_days` puts the setting back to its default, 2,555 days. *Control:* include the variable in every apply.

**R4. A passing test overstates a narrow policy exception.** An AWS organization policy exception limited to `sts:AssumeRole` and `sts:SetSourceIdentity` from Anthropic's broker roles (names starting with `anthropic-storage-broker-` or `anthropic-review-broker-`) should be enough. Anthropic, however, has seen the Claude Console's **Test setup** pass only with the account-wide exception. The test also skips the `review` role entirely. *Control:* don't take a pass as evidence that `anthropic-review-broker-` is covered; read the exception to check.